**Q: Is there anything in the Claude marketplace for people who run the Upbound Platform?**

Yes. The Claude marketplace lists a plugin called Upbound, and its purpose is to provide skills for working with the Upbound Platform. The listing names five areas that those skills cover: control planes, spaces, realms, packages, and fleet-wide resource queries. Its one-line description reads, "Skills for working with the Upbound Platform: control planes, spaces, realms, packages, and fleet-wide resource queries." Under "What's included", the Upbound plugin shows a skill named `upbound-hub`, and the listing page has an "Add to Claude" link.